"Add the CA to the tunnel" is a step that an engineer completes with an Owner (Owner or Primary Owner) when a Claude Enterprise MCP tunnel uses a newly created certificate authority (CA) of your own. Its position depends on the option. It's step 2 of "Your own CA", directly after you create the CA. It's step 3 of "Your own server certificate", after you issue the server certificate and before you check it.